**Opening the setup and choosing who signs assertions**

To configure Enterprise Managed Auth for a connector in a Claude Team or Enterprise organization, open the connector and click **Set up** on its **Auto-connect** row. Connectors with tabs keep that row under **Configuration**. The setup then asks whether the organization's identity provider or Claude issues the signed assertions. Picking the provider (**IdP-managed**) means registering Claude and the connector in Okta, as the first **Setup guide** step describes. The alternative is **Claude-issued**, and both options appear under **Identity source**.